**`rate_limits.device_verify`**

`rate_limits.device_verify` in the Claude apps gateway's `gateway.yaml` limits how many `user_code` submissions one IP address can make at `/device`. The `user_code` is a developer's code in the device-grant sign-in flow. The `max` key defaults to 10 and `window_seconds` defaults to 600. This limit is what stops someone from guessing another developer's code.

```yaml
rate_limits:
  device_verify:
    max: 10
    window_seconds: 600
```